Claude API version `2026-10-21` first appears in these releases of Anthropic's CLI and SDKs:

| Client | Package | Version |
|---|---|---|
| CLI | `ant` | 2.0.0 |
| Python | `anthropic` | 2.0.0 |
| TypeScript | `@anthropic-ai/sdk` | 1.0.0 |
| C# | `Anthropic` | 13.0.0 |
| Go | `github.com/anthropics/anthropic-sdk-go/v2` | 2.0.0 |
| Java | `com.anthropic:anthropic-java` | 3.0.0 |
| PHP | `anthropic-ai/sdk` | 1.0.0 |
| Ruby | `anthropic` gem | 2.0.0 |

Upgrading to the listed release moves requests to the new API version. Code that calls Claude 4.6 or lower models on Amazon Bedrock should keep its current SDK version.